**How do we get Claude Opus 5.6 on Amazon Bedrock in AWS GovCloud (US)? Do we turn on 30-day retention, or set up Enterprise Frontier Safeguards?**

Neither step is the route there. In AWS GovCloud (US), Claude Opus 5.6 is available only with zero data retention, so a 30-day retention mode isn't how you gain access. The model is offered there to customers who are eligible for Enterprise Frontier Safeguards.

Eligibility is the condition that counts: you don't set up Enterprise Frontier Safeguards to get this access. The practical next step is to ask your AWS account team whether your account can use Claude Opus 5.6 in AWS GovCloud (US).